**Writing a pre-flight validator for Claude Managed Agents domain lists. Which characters pass, and does an underscore or `:8443` break an entry?**

An underscore is fine, and a port is not. Each entry in `allowed_domains` or `blocked_domains` on the `web_search` and `web_fetch` tools is a plain hostname: a registrable domain name such as `example.com`, or a subdomain of one. Permitted characters are ASCII letters, digits, hyphens, underscores and dots.

Have your validator flag these, which the API rejects with a 400 `invalid_request_error`:

- a scheme, as in `https://example.com`
- a port, as in `example.com:443`
- embedded credentials
- whitespace
- a label that starts or ends with a hyphen, like `-docs.example.com`

Two exceptions are worth allowing for: one trailing `/` is ignored, and `web_search` entries alone may carry a path suffix.